Thinking titles, the beta status lines that stream while Claude reasons, work only on the Messages API. Claude Managed Agents does not offer them. Titles are switched on by setting `thinking.display` to `"titles"`, and an agent in Managed Agents has no `thinking` field, so there is no display setting to change. Developers who want to follow the progress of such an agent use session events.